**Web search in the Claude apps: what it is and what a response contains**

Web search lets Claude look things up on the internet during a chat. It adds real-time data to what Claude already knows, so a person weighing a decision can work from current information.

The feature is available with thirteen models, grouped here by family:

| Family | Versions with web search |
|---|---|
| Fable | 5.2, 5.1, 5 |
| Opus | 5.5, 5, 4.8, 4.7, 4.6 |
| Sonnet | 5.5, 5, 4.6 |
| Haiku | 5.5, 4.5 |

With one of these models selected and web search enabled, a question that benefits from current information causes Claude to invoke a search tool. The tool brings in content from the live web, and Claude uses that content to inform and ground its answer. Each of these answers carries citations, which let the reader check the sources personally.

A search unfolds in three visible stages. An indicator first tells the user that Claude is searching the web. Claude then processes several sources to find what is relevant. Finally it writes a conversational reply that contains direct citations, links to the sources for further reading, and quotes where quoting is appropriate.

Search results are not limited to prose. Claude can place images in the conversation, and it can also display interactive content in search results.